**My admin calls suddenly return 401**

*Everything worked earlier with the `org:admin` token I got from the `ant` CLI. Now my Claude Admin API requests for federation rules come back 401. Did I lose my role?*

Check the token first, because interactive `org:admin` tokens are short-lived. Refresh yours by rerunning the export in the same shell:

```bash
export ANTHROPIC_AUTH_TOKEN=$(ant auth print-credentials \
  --profile admin --access-token)
```

Should requests still return 401, sign in again with the same `ant auth login` command that you used originally, for example `ant auth login --profile admin --admin`. Then run the `export` command once more so that the shell holds the new token.